**I've watched old rituals hang around on my own team long after they helped anyone. Did the Claude Code team run into that when it went all in on agentic coding?**

It did, according to Fiona Fung, Director of Engineering for Claude Code and Claude Cowork, speaking at Code w/ Claude SF 2026. Her view was that teams adopt a process for a reason, to close a gap or make something work better, but once that gap is gone the obsolete process rarely leaves on its own. When agentic coding became the Claude Code team's default way of working, a lot of its existing processes stopped working. The team then rewrote its norms in four areas: planning, context gathering, code review and team makeup.